**Worked example: a tumor-normal pair through nf-core/sarek 3.7.1**

Suppose one patient has a tumor sample and a matched normal sample, each sequenced on lane L001, and the goal is somatic variant calling. The steps below follow the nf-core/sarek reference in the nextflow-development skill of Anthropic's Bio-Research plugin.

The input is FASTQ, so the CSV samplesheet uses the columns `patient,sample,lane,fastq_1,fastq_2`, with one row per lane of each sample. Had the data arrived as BAM/CRAM, the columns would be `patient,sample,bam,bai`. An added `status` column marks which sample is which, with 1 for tumor and 0 for normal:

```csv
patient,sample,lane,fastq_1,fastq_2,status
patient1,tumor,L001,tumor_R1.fq.gz,tumor_R2.fq.gz,1
patient1,normal,L001,normal_R1.fq.gz,normal_R2.fq.gz,0
```

Three somatic callers are listed: `mutect2` (GATK Mutect2), `strelka` (Strelka2 somatic) and `manta` (structural variants). The name `strelka` also appears among the germline callers. The somatic command uses the first two and adds `snpeff` for functional annotation:

```bash
nextflow run nf-core/sarek -r 3.7.1 -profile docker \
    --input samplesheet.csv --outdir results --genome GRCh38 \
    --tools mutect2,strelka,snpeff
```

In the reference's layout of the `results/` folder, analysis-ready BAMs named `*.recal.bam` sit in `preprocessing/recalibrated/`, filtered somatic VCFs in `variant_calling/mutect2/`, and annotated VCFs in `annotation/snpeff/`. The layout also shows `variant_calling/strelka/` and `multiqc/` folders, plus `variant_calling/haplotypecaller/`, which is where germline VCFs go.

If Mutect2 returns no variants, the advice is to return to the samplesheet and verify the tumor/normal pairing by checking the `status` column.